**Q: New admin here. The Plugins API shows `organization_installation_preference` on our plugin. Does every single member get that setting?**

Not always. For an organization-owned Plugin in a Claude Enterprise organization, `organization_installation_preference` is the organization-wide installation setting. Every member gets it unless an RBAC (role-based access control) Group they belong to holds its own setting for the Plugin. If the field says `available` but one group holds a different setting, the members of that group are the exception.

The value itself has two possible origins: it is either the Plugin's own setting or the default of the plugin marketplace that the Plugin lives in. The companion field `organization_installation_preference_inherited` tells you which, and is true when the value is the marketplace's default.